An all-or-nothing switch doesn't suit Rafael, who administers tools for a design agency. He wants designers to add plugin catalogs themselves, but he wants a say in which ones. In Claude Desktop on third-party (3P), version 20.24353.0 or later lets an administrator choose which marketplaces users can add. Rafael does it by setting `strictKnownMarketplaces` or `blockedMarketplaces` in the Enterprise Admin Console's JSON.

One check belongs before the rollout. Lists that were saved earlier apply too, so a list that a previous administrator entered months ago will shape what designers can add once their devices reach 20.24353.0. Rafael reviews any saved lists before the agency's devices update. If he ever wants to stop users from adding or using their own marketplaces in the app altogether, he sets `userPluginMarketplacesEnabled` to `false`.